# Health checking the MCP Inspector container

The MCP Inspector, a tool for connecting to and testing Model Context Protocol servers, is published as the container image `ghcr.io/modelcontextprotocol/inspector`. The image runs the web UI (`--web`) by default and can also run the command-line mode (`--cli`) or the terminal interface (`--tui`). Its health can be checked in two ways.

## The built-in probe

The image declares a Docker `HEALTHCHECK` that probes the web UI at whatever address the `HOST` variable binds. When both `INSPECTOR_TLS_KEY_PATH` and `INSPECTOR_TLS_CERT_PATH` are set, the probe uses `https`. Those two variables are how the Inspector serves its own UI over `https` when no reverse proxy sits in front of it.

Neither `--cli` nor `--tui` starts a web server, so a probe has nothing to contact in those modes. The health check recognizes them from the container's arguments and reports healthy for as long as they run. That is the case for this command, which lists a server's tools from the image's CLI mode:

```bash
docker run --rm ghcr.io/modelcontextprotocol/inspector --cli <target> --method tools/list
```

Here `<target>` is an ad-hoc target, meaning a server named on the command line. It is either a positional stdio command or `--server-url <url> --transport http`.

## The endpoint for orchestrators

An external orchestrator, such as a Kubernetes probe or a Compose `healthcheck`, can send `GET /healthz` to the web port, which is `6274` by default in the image. The request needs no token, and the response body contains only this:

```json
{"status":"ok"}
```